A team building a museum guide app has one floor plan picture that Claude needs to see when visitors ask for directions. The picture has no web address, and the developer would prefer to upload it to Anthropic and point to that copy instead of pasting encoded image data into the request.

The Messages API has a source type for this. An image content block's `source` object can use the type `file`, which references an image that was uploaded through the Files API. The work has two parts: upload the floor plan with the Files API, then refer to the uploaded image from a block with `"type": "image"` in the `user` message.

The other two source types work differently. With `base64` the image data is in the request itself, and with `url` the request holds a web address. Only `file` refers to a Files API upload.